Skills committed to a repository's `.claude/skills` directory are always readable by an agent in self-hosted Claude Managed Agents, which means every committer has a channel for instructing it. The safeguard is to review who holds commit access before the repository is attached to a session. One server setting relates to these skills, and its effect stops at whether the server points agents to them. That setting is `git.repository_skills`, and `false` turns the pointing off without blocking reads.